A procurement manager named Delphine plans to let Claude read supplier websites and compile price comparisons. A colleague warns her that a web page could carry hidden text that steers the assistant. She asks whether that problem has been fully solved.

It hasn't. The attack is called prompt injection: instructions planted in content that Claude reads. Claude Cowork has unique risks because of its agentic nature, meaning it takes actions on a task, and because it has internet access. Anthropic has implemented safety measures, including model training and content classifiers, but the risk of prompt injection attacks is non-zero.

Delphine can use Cowork for the comparison as long as she treats the safeguards as reducing the risk instead of removing it. In practice she limits browser and web access to trusted sources and monitors Claude for suspicious actions during the task.